The comps-analysis skill in Anthropic's anthropics/financial-services repository uses text color in the data rows of a comparable company analysis to separate two kinds of cells. Formulas appear in black text, and hardcoded inputs, meaning raw values typed in rather than calculated, appear in blue text. This is part of the skill's default formatting, so the user's stated preferences or an uploaded template take its place when they specify something different.